**Are tracing settings fixed once the Anthropic PHP client is built?**

*I've always believed OpenTelemetry configuration for the Claude client is constructor-only, so anything request-specific means building another client. True?*

No. The Anthropic PHP SDK accepts OpenTelemetry settings in two places. Settings for a whole client go in the `openTelemetry` named argument of `new Client(...)`. Settings for a single call go under the `openTelemetry` key of that call's `requestOptions` argument.

```php
// Client level
$client = new Client(
    openTelemetry: ['tracerProvider' => $tracerProvider],
);

// Call level
$message = $client->messages->create(
    maxTokens: 1024,
    messages: [['role' => 'user', 'content' => 'Hello, Claude']],
    model: 'claude-opus-5-6',
    requestOptions: ['openTelemetry' => ['conversationId' => 'conv_42']],
);
```

In this example, the client is told which tracer provider to use, and one request carries a conversation ID. Note the difference in form: the first is a named argument, while the second is an array key nested inside `requestOptions`.